Each test case that Claude generates in the Claude Cookbook's Python recipe for synthetic test data can serve as an example for the next request. Once the recipe has parsed the variable values into a dictionary called `extracted_variables`, it adds that dictionary to the examples list that `get_test_data`, the function requesting test cases from the Claude API, receives on subsequent calls. That list is `USER_EXAMPLES`.

```python
USER_EXAMPLES.append(extracted_variables)
```

To start over without the accumulated cases, assign `USER_EXAMPLES = []` again, as the recipe does before generating from an edited plan.